Ampolletta is a plugin made by GLP Labs and offered in the Claude marketplace, where it is filed under the category Claude settings. According to its listing, the plugin's purpose is "Claude's usage limits always in view, in plain words". That tagline appears in two languages, English first and Italian second, with the Italian reading "I limiti di Claude sempre in vista, in parole semplici".